An IT lead at a Chilean engineering firm has been asked to check what a public procurement plugin actually installs before the bids team starts using it in Claude.

The Masnet plugin for Claude has two kinds of parts. The first is the Masnet MCP connector, which connects to `mcp.masnet.com`. The second is a set of seven skills, each teaching one workflow:

- `masnet-acciones-y-propuestas`
- `masnet-bases-y-kim`
- `masnet-configuracion`
- `masnet-licitaciones`
- `masnet-mercado-y-precios`
- `masnet-ordenes-de-compra`
- `masnet-primeros-pasos`

The connector is the link to Masnet itself, and the skills cover actions, tender documents and the KIM assistant, company configuration, tenders, market prices, purchase orders and first steps. He can report back that the plugin is one connector plus those seven skills.